# Troubleshooting: a personal GitHub token did not import into Claude Code

**Symptom.** A user tried to import a personal GitHub access token for use with Claude Code and says that it did not work.

**Where to look.** The Claude Compliance API activity feed records such an attempt as a `github_token_import` activity (`GitHubTokenImport`). It describes the attempt, so it covers rejected and failed imports as well as successful ones. Filter the feed to that type:

```http
GET /v1/compliance/activities?activity_types[]=github_token_import
```

**What to read first.** The required `result` field holds the outcome. It has eight possible values:

| Outcome | `result` values |
|---|---|
| Imported | `"imported"` |
| Rejected | `"rejected_feature_disabled"`, `"rejected_invalid_credential"`, `"rejected_missing_repo_scope"`, `"rejected_tenant_not_ready"`, `"rejected_zdr_policy"` |
| Failed | `"failed_internal"` |
| Other | `"unspecified"` |

The required `source` string says how the token was imported.

**Finding the right attempt.** The optional `github_username` field names the GitHub user that the token authenticates as, but only when that is known. The optional `granted_scopes` field is a string with the scopes granted to the token, present when available; it is worth reading when `result` is `"rejected_missing_repo_scope"`. Expect either field to be missing or null on some attempts.

**A dead end to avoid.** The schema includes `token_fingerprint_sha256`, but it is not populated. You cannot use it to match an activity to a particular token.

**If the attempt is not on the first page.** A page can contain fewer than `limit` activities while `has_more` is `true`, so continue paging until `has_more` is `false`.